More than $20 USD per session, against roughly $3, was the gap Anthropic found on a 20-issue triage job with a 6-minute pause at each turn. On Claude Fable 5.2, keep-alive requests (`max_tokens: 0` calls that refresh a 5-minute cache) held a session to $2.50 and the 1-hour cache to $2.61; Claude Fable 5.1 came to $2.62 and $3.01. The outlier was the unrefreshed 5-minute prompt cache, at $20.36 on Claude Fable 5.2 and $22.89 on Claude Fable 5.1.